**Federation is configured, yet something else takes precedence**

A workload has Workload Identity Federation set up for the Claude API, so it can exchange its identity token for access tokens, but its federation settings aren't the ones in effect. One cause to check is a leftover from a cURL request, such as a Claude Managed Agents (beta) session call. The access token for that request lives in an environment variable meant only for the shell running cURL. If it was set more broadly, it wins over federation there too. The variable is `ANTHROPIC_AUTH_TOKEN`.